Four million tokens served from the prompt cache cost one dollar on Claude Mythos 5.1, since each million is billed at $0.25. The charge is called a cache read, and here it is 2.5% of base input. Claude Fable 5.1, Claude Fable 5.2 and Claude Mythos 5.2 use that percentage as well, but it does not carry over to every model. Claude Opus 5.6, Opus 5.5, Sonnet 5.6 and Sonnet 5.5 charge 5% of base input, and the remaining models charge 10%.